**Automatic import of earlier third-party sessions**

Automatic import is a feature of Claude Desktop on third-party (3P), the mode that uses an organization's own inference provider. It copies into your history the chats, tasks, and Code sessions that the app stored on the same computer under an earlier third-party configuration. Whether it runs depends on the deployment. For an organization managed from the Enterprise Admin Console, the default is on or off depending on the inference provider, and the administrator can change it. Every other deployment runs the copy only when the administrator turns it on.